**Q: My design lead says Roboto or the system font stack is always the safe choice. Should I make that the rule in our Claude Opus 4.5 system prompt if we want pages with personality?**

For distinctive pages, Anthropic's sample `<frontend_aesthetics>` system prompt points the other way. It lists Inter, Roboto, Arial and system fonts as overused families to avoid, and its typography instruction reads:

```text
- Typography: Choose fonts that are beautiful, unique, and interesting. Avoid generic
fonts like Arial and Inter; opt instead for distinctive choices that elevate the
frontend's aesthetics.
```

The snippet also anticipates that banning a few fonts can leave a new favorite in their place. Near its end it tells the model:

```text
You
still tend to converge on common choices (Space Grotesk, for example) across
generations.
```

So Space Grotesk appears there as an example of a repeated choice to break away from, and it is not a recommended replacement for Roboto.